**Q: I'm new to our platform's Claude integration. My status check found a customer whose Enterprise Frontier Safeguards status says "rejected." Do I just log it and see whether it clears up?**

Logging isn't enough. When `programs.efs.status` on a customer's user profile reads `rejected`, move that customer's traffic off Enterprise Frontier Safeguards (EFS). C# and Go developers will see the field as `Programs.Efs.Status`.

You can meet this value after onboarding, because Anthropic can withdraw an approval and then refuse the customer's requests in a workspace with EFS on.

One exception applies. If the customer gets zero data retention (ZDR) instead of EFS, use the rules for stopping ZDR in place of this response.